**Decision guide: data handling options on Claude Models on Google Cloud (Anthropic managed)**

Organizations that reach the Anthropic-run Claude API through Google Cloud, on the offering named Claude Models on Google Cloud (Anthropic managed), can choose among several compliance and data handling options. They are obtained in different ways, and some affect one another.

| Need | Option | How you get it |
|---|---|---|
| Recorded activity events | Compliance API setting and Activity Feed | Toggle in the Claude Console; feed through the API |
| Safety cases | Safety Cases API (beta) | API calls, allowed by `roles/claude.admin` among the predefined roles |
| Your own encryption key | Customer-managed encryption keys (CMEK) with Google Cloud KMS | Account representative turns it on first |
| Zero data retention (ZDR) | ZDR arrangement | On request |
| HIPAA readiness | Organization-wide configuration | Claude Console, once requirements are met |

**If you have ZDR and also need HIPAA readiness:** enabling HIPAA readiness in the Claude Console requires an organization without ZDR. Set up a second organization in a different Google Cloud project, and make sure that it has active negotiated pricing with Anthropic of its own.

**If you want your own key:** ask your Anthropic account representative to turn on CMEK for the organization that setup created. Then, in the Claude Console, create, add, verify, and attach the key with the "Set up CMEK with Google Cloud KMS" guide, reading its **Claude Platform** tab for the Console steps.

**If you are weighing HIPAA readiness:** treat it as one-way. It covers the entire organization, is not inherited from any other Anthropic organization, and cannot be disabled by an administrator once enabled. Review the feature eligibility table and "What HIPAA readiness does not cover" first.